Full Protocol mode is the option in Anthropic's clinical-trial-protocol-skill (anthropics/life-sciences repository) that produces a complete clinical trial protocol. It guides the user through Steps 0-5 in sequence. The mode includes everything Research Only mode does, which is collecting intervention information, researching similar trials and finding FDA guidance and regulatory pathways, and adds generation of all protocol sections. After Step 4 it pauses so the user can review the draft, and it generates the final protocol document when the user is ready.